# Skipping the scan for tiny text files

An aquarium's IT developer adds a fast path: uploads to Claude that are reported as plain text under 10 KB are allowed without inspection, and their names are written to the application log for reference.

With Inference hooks file checks (beta, Claude Enterprise organizations only), those details come from the file frame that Anthropic sends the AI security server, and they are untrusted. The caller can choose `file_name` and can influence `media_type` and `size_bytes`. None of the three need match the file, so a very different file could qualify for the fast path. Anthropic can also clean or shorten `file_name`. A shortcut keyed on these fields shouldn't be what exempts a file from inspection.

The log line needs changing too: `file_name`, `actor`, and `content` can hold personal data and should stay out of general-purpose logs.